**Can I keep one endpoint and switch between workspaces in different regions just by changing a header? This is Claude Platform on AWS.**

Not across regions. Inference and resource requests do name their target workspace in a header, `anthropic-workspace-id`, whose value is `wrkspc_` followed by an alphanumeric identifier:

```text
anthropic-workspace-id: wrkspc_01AbCdEf23GhIj
```

Each workspace, however, is bound to exactly one AWS region and can be accessed only through that region's endpoint. If the workspace above was created in `us-west-2`, the request has to go to the `us-west-2` endpoint. Moving to a workspace in another region means changing both the header value and the endpoint. That region controls which gateway endpoint you call; it doesn't pin where model inference runs.